Lucía's game studio calls Claude on Google Cloud's Agent Platform through several Google endpoints, and she can't tell which key and bucket setting applies to which traffic.

The Claude API's beta Google-managed project data controls set keys and buckets per region, and a request's region follows from the Google endpoint it is sent to:

- `us`: the US multi-region endpoint and the regional endpoint of every location whose name starts with `us-`
- `eu`: the EU multi-region endpoint and the regional endpoint of every location whose name starts with `europe-`
- `sg`: the `asia-southeast1` regional endpoint
- `global`: the global endpoint, wherever Google serves the request

She matches each service's endpoint to a code, then looks that code up in the response of `GET /v1/organizations/providers/google/projects/{project_number}/data_controls` (header `anthropic-beta: google-managed-data-controls-2026-09-01`). Anthropic may add regions, so her code tolerates unknown codes.